Suppose a Claude for Government member reports that they can't bring over their web app data because Claude Desktop says import is off, or because the settings page for importing isn't there at all. Provided the member's Claude Desktop is up to date, the administrator's next step is to get in touch with the organization's Anthropic representative about the **Import & export** page.